# The Delegation Diligence Loop

Many people hesitate to give data analysis to an AI because they cannot tell whether the results are trustworthy. Claude Academy's Claude 101 course addresses this with the delegation diligence loop, which it presents through a video taken from Anthropic's AI Fluency for nonprofits course. The method builds confidence in an AI's analytical ability by testing it on data you have already analyzed yourself.

The name joins two competencies from the 4D Framework for AI Fluency. Delegation means deciding which work goes to people and which goes to AI. Diligence means using AI responsibly, which here takes the form of checking what the AI can actually do. The two form a loop because what you learn from that checking can change what you hand to the AI next time.

One pass through the loop runs as follows. You pick a specific analytical task and state precisely what you need from it. You locate past data on which you already finished that analysis. Working with the AI, you try to reproduce your earlier result and evaluate its output systematically. You then identify the gaps, refine how you delegate, and run the test again.

The process ends in one of two ways. When the AI demonstrably produces correct results, you hold an approach that you can apply confidently to new data. When several rounds of refinement still fall short, you have learned that this task should not be delegated to AI.

Any analytical task you are thinking of delegating can go through the same test. Donor analysis, budget forecasting, survey synthesis and outcome tracking are all candidates: you test first, validate what works, and then either apply it with more confidence or find out what to keep out of AI's hands altogether.